"Did we forget to send the instructions?" asks a developer of a home-renovation estimator. In the trace of a long chat, the system prompt is missing, the opening messages are gone, and the customer's floor-plan image isn't shown.

Before suspecting the request, look for `anthropic.content.truncated` on the span, the step of the OpenTelemetry trace. A value of `true` means the content exceeded the limit (0.75 MB per span by default in Full content mode) and the Anthropic SDK or the Claude API shortened it. Request spans drop the system prompt and the earliest messages first. Tool spans are cut from the other side, dropping blocks from the end of the result.

The floor plan has its own explanation: images and documents appear in span content only as their type. To keep long text whole, raise or remove the limit if the observability platform accepts larger payloads.